**Planning to enable programmatic calling on eight brand-new tools at once and debug from Claude's final answers. Reasonable?**

Change the order. Test each tool independently before you enable programmatic calling for it, so you know it works by itself before Claude's code starts invoking it.

Final answers are also a thin record. In programmatic tool calling, where Claude writes code that calls your tools inside a code execution container (`code_execution_20260120` or later), tool results are not added to Claude's context; only the final code output is. Log all tool calls and their results in your application so you can track the flow step by step. The `caller` field then confirms which of those calls were programmatic.